**I just installed Claude Code and I'm staring at an empty prompt. Is there a list of example prompts somewhere?**

Yes, the Claude Code prompt library is a page of copy-paste prompts, tagged by task and role. It is meant for two situations: when you're not sure where to start, and when you want to explore ways of working you haven't tried. One example for getting oriented in a new repository:

```text
give me an overview of this codebase: architecture, key directories, and how the pieces connect
```

Treat the entries as starting points rather than scripts. Swap in your own file names and numbers before sending one, and read the **Why this works** note under a prompt's title to see the pattern, so you can write your own.